# Porting guide: compaction when an agent moves from the Messages API to Managed Agents

An agent that calls the Messages API asks for threshold compaction (beta) with a `compact_20260112` edit, which summarizes older context at a token threshold. Four things change when that agent becomes a Managed Agents session.

**1. The platform must offer it.** The Claude API, Claude Platform on AWS and Claude Models on Google Cloud (Anthropic managed) each list compaction in beta for both the Messages API and Managed Agents. Amazon Bedrock and Amazon Bedrock (bedrock-runtime) list it for the Messages API alone. A team starting from either Bedrock listing therefore has to look to another platform for compaction in Managed Agents.

**2. The opt-in step goes away.** Managed Agents always compacts, fitting the session's conversation history into the context window. Nothing has to be enabled.

**3. The signal is an event.** Each time Managed Agents compacts a session's history, it emits one `agent.thread_context_compacted` event. Code that needs to know about compactions should watch for that event.

**4. The model list grows by one.** On the three platforms that offer both products, the Managed Agents list equals that platform's Messages API list plus Claude Haiku 4.5. A model that had threshold compaction before the port is still listed afterward on the same platform.

**Porting in the other direction.** The extra model matters when a session moves back to the Messages API. Claude Haiku 4.5 has compaction in Managed Agents only, and no platform lists it for the `compact_20260112` edit. The Haiku model listed for Messages API threshold compaction is Claude Haiku 5.5.